**To take someone off one workspace, I just hit Remove member on the Claude Console's Members page, correct?**

Only after you've chosen the workspace. If the **Workspace** dropdown shows **All**, **Remove member** removes the person from your whole organization instead of from one workspace.

The safe sequence in the Claude Console is this:

1. On the Members page (`platform.claude.com/settings/members`), select the workspace from the **Workspace** dropdown menu.
2. At the end of the member's row, open the **More actions** menu (three dots) and select **Remove member**.
3. Click **Remove** to confirm.

Organization admins and billing members can't be removed from a workspace while they hold those organization roles.